An "emergent ability to pull complex data and perform with an efficiency that wasn't previously possible" is what one customer reported seeing in a model when comparing it with others. The customer also singled out the low friction with which the model carried out multi-step workflows. These remarks, quoted by Anthropic on its Claude for financial services page, concern Claude Fable 5.